The subpoena-triage skill in Anthropic's claude-for-legal litigation-legal plugin opens its statement of purpose with "Subpoenas arrive with deadlines" and then names four ways a response can fail. They are missing the deadline, over-producing, under-producing and missing a motion-to-quash window. According to the skill, over-producing means privilege waiver or bearing a burden that should have been objected to, while under-producing creates contempt exposure.